`commonroom_list_action_logs` is the tool that the Common Room contact-actions skill, in Anthropic's knowledge-work-plugins repository, uses to report the results of a run. Claude is told to read it with the runId, the run's identifier, and to follow `nextCursor` until `hasMore` is false, since a run can hold up to 1,000 contacts. Outcomes arrive after the run starts. If most contacts are still pending, the skill has Claude say so and offer to check again.